A laundromat chain's text-message bot is being trialled on Sonnet and Haiku models, and the developer needs exact strings for the config file. She is unsure which ones end in a date.

The bot runs on Claude Models on Google Cloud (Anthropic managed), the Claude API reached through a Google Cloud project, where model IDs match the Claude API's. Four Sonnet models are offered:

* Claude Sonnet 5.6: `claude-sonnet-5-6`
* Claude Sonnet 5.5: `claude-sonnet-5-5`
* Claude Sonnet 5: `claude-sonnet-5`
* Claude Sonnet 4.6: `claude-sonnet-4-6`

Two Haiku models are offered:

* Claude Haiku 5.5: `claude-haiku-5-5`
* Claude Haiku 4.5: `claude-haiku-4-5-20251001`

Among these six, only Claude Haiku 4.5 has a date suffix. She copies each ID as written into the `model` field of her Messages API requests.